**Direct and templated resources in MCP**

Direct resources and templated resources are the two main types of resource (read-only data endpoint) that a Model Context Protocol (MCP) server can define. They differ in the shape of the URI. A direct resource has a static URI that contains no parameters, like `docs://documents`. A templated resource includes parameters in its URI, like `docs://documents/{doc_id}`, where `{doc_id}` is the parameter.